**An agent ends its turn while its work continues**

In the Claude Managed Agents beta, an agent can finish its turn, or move on to something else, while many other agents are still working for it. This happens when the agent has written a program that organizes those agents into phases and merges their results, and the server is executing that program in the background. The program is called a workflow, and the execution is called a workflow run. Both belong to dynamic workflows, configured with the `multiagent_20261001` type, which is unavailable on Amazon Bedrock.